# Choosing an MCP Elicitation Mode and the Checks That Go With It

A Model Context Protocol (MCP) server can request information from a user through elicitation in two modes. Form mode collects structured data against a JSON schema, and URL mode directs the user to an external URL. These questions follow the 2026-07-28 specification.

**Are you asking for a secret?** If the request involves a password, an API key or similar sensitive information, form mode is ruled out: servers **MUST NOT** request such data that way and **MUST** use URL mode instead. Servers also **MUST NOT** send a mode that the client does not support.

**If you use form mode, who validates?** Both sides are advised to. The client **SHOULD** check every response against the schema that the server provided, and the server **SHOULD** confirm that what arrives matches the schema it requested.

**If you use URL mode, who opened the link?** An attacker can pass the URL to a victim, which makes it a phishing risk. Before accepting information, the server **MUST** verify the identity of the user who opens it. The method depends on your deployment:

| Situation | Approach |
|---|---|
| A session cookie or equivalent is available in the browser | The typical method is to use the MCP authorization server to identify the user through that cookie or equivalent. |
| The server is not accessible via the web and cannot use a session cookie | The server must use a different mechanism to establish that the person opening the URL is the person for whom the elicitation was generated. |

The same-user check is required in both rows; only the mechanism changes.